The feature is called context editing, but its beta header uses other words, so the string is easy to misremember. When you enable this Claude API beta from the Anthropic Python SDK, the header begins with "context-management" and ends with a date: `context-management-2025-06-27`. It goes in the `betas` list of a `client.beta.messages.create` call, as in this request to `claude-opus-5-6`:

```python
from anthropic import Anthropic

client = Anthropic()

response = client.beta.messages.create(
    model="claude-opus-5-6",
    max_tokens=1024,
    messages=[{"role": "user", "content": "Hello, Claude"}],
    betas=["context-management-2025-06-27"],
)
```